# Reply to a support ticket: "The Claude Tag events have less in them than I expected"

Thanks for sending the Activity Feed events. You mentioned that your Claude Enterprise organization uses a customer-managed encryption key and makes these changes with the Claude Tag API, which is in beta. Some of the gaps come from the key, and others apply to every organization.

**Gaps linked to the key**

Your credential and rule events keep their IDs, but fields such as `updated_fields`, `hosts`, and `methods` are empty, whatever the change was. A rule event describes a domain entry or the hosts and paths that get a credential. An organization that couldn't be checked for such a key sees the same empty fields.

Under that same condition, the Bundle event `ccr_agent_proxy_profile_updated` sets `plugin_ids_incomplete` to `true`, and both `plugin_ids_added` and `plugin_ids_removed` can be empty. The flag has other causes too, such as a list cut at 100 plugins or a removed entry that wasn't a valid plugin ID. An event that has no value for the flag doesn't name the changed plugins at all.

The repository that you removed appears in `github_access_changes` by ID only. This happens when an organization uses, might use, or couldn't be checked for a customer-managed key. It also happens when the change used the API and the organization stores data outside the US.

**Gaps that everyone has**

No credential event or rule event holds a secret, and none holds the text of a path prefix or path pattern. The Bundle event never holds the text of the instructions. For current path text, read the credential or the domain entry. A read-only credential's paths appear only in claude.ai.